After a successful browser login with the Anthropic CLI, `ant models list` works and so does an SDK program that builds a bare `Anthropic()` client, yet a shell script that pulls its key from the environment still fails. The first two find the OAuth profile from `ant auth login` on their own. The script looks for a value that the login doesn't supply. It depends on API-key authentication, which means setting `ANTHROPIC_API_KEY` in the environment.